An engineering manager wants forty microservices reviewed for the same outdated pattern, with one combined report at the end. Her team's first attempt with the TypeScript Agent SDK launches agents one by one and stitches the answers together in custom code.

The `Workflow` tool suits this job. It runs a dynamic workflow, which is a script that orchestrates many subagents in the background and returns one consolidated result. The tool is available in Agent SDK v0.3.149 and later.

Every field of `WorkflowInput` is marked optional in the type, yet a call needs at least one of three: `script` (an inline workflow script), `name` (a built-in or saved workflow), or `scriptPath` (a script file on disk). If the team has saved a workflow called `service-review`, this input is enough:

```json
{ "name": "service-review" }
```